**Shut down too early to record the names**

A developer upgrading a real-estate listing writer stopped the old Docker Compose stack, then learned that `keep-names.sh` never ran. In self-hosted Claude Managed Agents, this script writes the database and volume names to `.env` by reading the old containers, so they must be brought back up.

Use a terminal set up as for preparing the new release, go to the old Compose directory, and substitute the new directory's full path:

```bash
docker compose up -d
sh "<new-directory>/keep-names.sh" && cp .env "<new-directory>/"
```

Because the script didn't run the first time (the same applies if it failed), the settings file needs copying too:

```bash
cp compose.config.yaml "<new-directory>/"
```

Skipping that copy makes the server start on default settings without any warning. Both copies overwrite files, so redo the new release's edits afterward.